**Questions and answers: telemetry destinations in the Claude API**

*What is a telemetry destination, and how is one created?*
It is an OpenTelemetry destination registered for an organization. Create a Telemetry Destination, `POST /v1/organizations/telemetry_destinations`, registers one.

*How can an organization see the destinations it has?*
`GET /v1/organizations/telemetry_destinations` lists them with the newest first. Optionally, it returns only the destinations that cover given workspaces.

*Where are recent delivery results found?*
Retrieve a Telemetry Destination, `GET /v1/organizations/telemetry_destinations/{destination_id}`, reads the most recent delivery results together with the destination's configuration and state.

*Which call changes the workspaces a destination covers?*
Update a Telemetry Destination does, using `POST` on `/v1/organizations/telemetry_destinations/{destination_id}`. The same call changes the destination's settings or its state.

*What goes away on deletion?*
`DELETE /v1/organizations/telemetry_destinations/{destination_id}` deletes both the destination and its workspace list.

*The test endpoint returned 200. Did the destination accept the test span?*
Not necessarily. `POST /v1/organizations/telemetry_destinations/{destination_id}/test` responds with 200 whether or not the destination answered with a 2xx status. The outcome is in the response's `result`, whose type is either `success` or `failure`. For a `failure`, the reason appears in `error`.